**Can a script open files or make network requests directly?**

*I figured the agent's script could read a file or fetch a URL by itself, and that the agent could still call a tool directly for quick jobs. Claude Managed Agents, async tools.*

Neither assumption holds. With async tools in the Managed Agents beta (header `managed-agents-2026-04-01`), a script has a single route to files, the network, and credentials: calls. Anything it needs from those resources goes through a tool call.

The rule also binds the agent. Its tool calls have to come from a script, however small the job. When the agent calls one of its tools outside a script, the call doesn't run, no event is produced for it, and the agent receives an error.